**A short request body with a real token count**

A board member of a housing co-op built a bot that answers questions about the bylaws. He moved the bylaws PDF out of each request and now sends only a short identifier. He expected usage charges to vanish, yet input tokens still appear for every question.

The Files API on Claude Platform removes the need to re-upload content. It doesn't make the content free to use. Uploading the PDF carried no charge, and listing it, reading its metadata or deleting it costs nothing either. When a Messages request references the file by `file_id`, however, the file content used in that request is priced as input tokens.

His cost estimate should treat the bylaws as input in each request that references them. For questions that have nothing to do with the bylaws, the bot can leave the `file_id` out.